A firmware engineer notices that on a sluggish network drive the changes pane in Claude Code updates some seconds after each edit. The diff mod, the `/diff` plugin, waits after a slow fetch of the repository's changes, which the built-in panel does not do.

A fetch counts as slow when its reads, not counting the hunks, took longer than 150 ms, the delay that already groups refreshes. The next fetch caused by an edit, a command or a moved HEAD then waits that long once the slow fetch ends, at most 30 seconds. If the reads took four seconds, the wait is four seconds.

Timeouts follow a separate rule. After a fetch that read nothing because git timed out, the pane waits at least 10 seconds, doubling with each timeout in a row up to a minute.